**Do telemetry destination headers survive a Terraform import?**

*I imported an `anthropic_beta_telemetry_destination` with the Anthropic Terraform provider, and the generated config has no `headers_wo`. Has it lost the API key for our observability platform?*

No. The imported destination keeps the request headers that it sends to your observability platform, including that platform's API key. The generated configuration omits `headers_wo`, the write-only argument for those headers, because the API never returns header values.

If you want Terraform to manage the headers, set two arguments on the `anthropic_beta_telemetry_destination` resource: `headers_wo` with the header values, and a new `headers_wo_version`. Both changes need to go into the same apply. Since the API won't hand the values back, you have to supply them yourself.